A Console Admin API key has the form `sk-ant-admin01-...` and is created on the Admin keys page of the Claude Console, at `platform.claude.com/keys/admin-keys`. It serves the Admin API. In the Compliance API it works with the Activity Feed and with Safety Cases. Safety Cases carry a timing condition: the key has to be created while the Safety Cases API is available.